When Claude only generates ideas, the user is the one who judges them, so closing reflection questions are usually unnecessary. A reply that moves from listing ideas to recommending one ("go with option B because…") is different: that recommending portion can deserve follow-up questions, though the idea list alone would not have. This distinction between a pure brainstorm and one that turns into concrete recommendations is drawn in discernment-nudge, one of the skills in Anthropic's GitHub repository anthropics/skills.